# Event types in the Claude for Government Compliance API

Each audit event that the Claude for Government Compliance API returns has a `type` field. Its value follows a dotted `resource.action` pattern: the part before the dot names the kind of thing involved, and the part after it names what happened. In `org.renamed`, the resource is an organization and the action is a rename.

The categories emitted today include the following, each shown with example types rather than a complete list.

| Category | Example types |
| - | - |
| Users | `user.created`, `user.signed_in`, `user.role_changed`, `user.seat_tier_changed`, `user.deactivated`, `user.reactivated` |
| Organizations | `org.created`, `org.renamed`, `org.deactivated` |
| Credentials | `api_key.created`, `api_key.revoked` |
| Seats and tiers | `seat_allocation.set`, `seat_allocation.tier_assigned`, `seat_tier.created`, `seat_tier.updated` |
| Configuration | `org_config.capabilities_set` |
| Tenant | `tenant.sso_configured`, `tenant.admin_added`, `tenant.config_set` |

The tenant category differs from the others in who can see it. A tenant can contain several organizations, and its own activity, such as configuring single sign-on or adding a tenant administrator, is returned only to keys created in the tenant admin portal. A key made in an organization admin portal never receives `tenant.*` events.

The set of types is open, and new ones may appear over time. A collector, the program that pulls events and passes them to a log management system or SIEM, should therefore forward a type it doesn't recognize instead of rejecting it. A collector that checks `type` against a fixed list and discards the rest would drop any event type added after the list was written.